**Getting a mean F1 score over a question set**

To score a whole set of deep-research questions, an evaluation needs one record per question: the tool call count, input and output tokens, the F1 value and the extracted answer. Averaging the F1 column in pandas gives the overall result. The Claude Cookbook's Python agentic search harness for the Messages API fills those records with its agent loop, `sample()`, followed by its model-as-judge grader, `grade_response()`, with the judge held at `claude-opus-4-6`.

```python
GRADER_MODEL = "claude-opus-4-6"

rows = []
for q in SAMPLE_QUESTIONS:
    r = sample(q["problem"])
    g = grade_response(client, GRADER_MODEL, q, r["text"])
    rows.append(
        {
            "tool_calls": r["tool_calls"],
            "in_tokens": r["usage"]["input_tokens"],
            "out_tokens": r["usage"]["output_tokens"],
            "f1": g["f1"],
            "answer": g["extracted_answer"][:60],
        }
    )
mean_f1 = pd.DataFrame(rows)["f1"].mean()
```